**The check-tests.sh Stop hook example**

The script `.claude/hooks/check-tests.sh` is the example Stop hook in Anthropic's April 7, 2026 Claude Code subagents guide. When Claude finishes its turn, the Stop event fires and the script runs the test suite. If tests fail, it returns JSON with `decision: "block"` and a reason. Claude Code then keeps Claude from stopping and feeds the reason back as an instruction to keep working. A `stop_hook_active` guard at the top prevents infinite loops: if Claude is already continuing because of a previous stop-hook block, the script lets it exit.